Mei is writing the last step of an MCP tool handler for a weather service that changed its login questions during an upgrade. The answers arrive over separate calls, and she wonders where to find them all at the end.

In the rolling-upgrade workflow of Model Context Protocol proposal SEP-2322 (created 2026-02-03), the client's third tool call carries both parts: the response to the new input request and the echoed `requestState`, the opaque string the server issued earlier.

```json
{
  "jsonrpc": "2.0",
  "id": 3,
  "method": "tools/call",
  "params": {
    "name": "get_weather",
    "arguments": { "location": "New York" },
    "inputResponses": {
      "microsoft_login": {
        "action": "accept",
        "content": { "name": "mei" }
      }
    },
    "requestState": "foo"
  }
}
```

Mei's handler validates the state, reads the earlier "github_login" answer from it, takes "microsoft_login" from `inputResponses`, and returns a complete response. The "google_login" answer that arrived on the second call was meant for the old version; the new version no longer needs it, so it doesn't matter.